Before writing a line of code, the maker of a crossword-construction app sketched what it would take for Claude to search her word list. Her checklist read: catch each tool call, run the search, package the tool result, send it back, keep the conversation history straight, and decide what happens when the search fails.

That checklist describes tool use done by hand, where tool calls, tool results, and conversation management are all the developer's job. Anthropic's SDKs offer a beta tool runner that removes it. The runner takes on the agentic loop (the repeated exchange of requests, tool calls, and results), error wrapping, and type safety. She defines the word search with her SDK's tool helper and passes it to the runner. A manual loop would be the better fit only if she needed human approval, custom logging, or conditional execution.